Even the most generous estimate put a premium Claude tier over budget for a multi-step bookkeeping agent, so the developer prepared to drop it. A colleague recalled a report of that tier finishing similar jobs in fewer tokens.

The report matters. In a Claude API cost search, moving a tier from the model × effort grid to the above-grid extension, where it serves as a quality probe, needs overdetermined evidence. First, no projection within the error band may bring its low-effort cell under the next tier down's medium cell. Second, no measured or reported token-economy evidence may suggest that the tier closes the gap in this workload's regime.

Smarter tiers spend fewer tokens per task, but how many fewer depends on the regime and the model pair, and economies measured so far are single-draw readings. They give direction, not magnitude. If the report fits this agent's regime, the tier stays.